**Q: Our UI has a model picker. If a user flips from Claude Fable 5.1 back to Claude Fable 5 mid-chat, does the earlier reasoning come along?**

It doesn't. As of September 1, 2026, thinking blocks from Claude Fable 5.1 and Claude Mythos 5.1 were preserved across turns only for the model that produced them or a newer one. Claude Fable 5 is the predecessor of Claude Fable 5.1, so when you replay the history to it, the Claude API drops those thinking blocks.

To see when this happens, send the `thinking-binding-controls-2026-08-01` beta header. Dropped blocks are then reported in the `input_transformations` field of the response.